A Claude Managed Agents (beta) session has two prerequisites, since it references both of them. One is an agent, the definition of model, system prompt, tools, MCP servers and skills. The other is an environment, the configuration for where the session runs. Both are created before the session starts. The agent needs creating only once, after which any later session can refer to it by its ID.